No cluster is needed to authenticate to the Claude API with a SPIFFE identity from Idira. A service on a virtual machine or a physical server can use Workload Identity Federation just as a Kubernetes pod can. What the three cases have in common is one component that must be running on the host where the workload lives: the SWA Agent from Idira Secure Workload Access (SWA).